Web search, when enabled or disabled in a Claude API request, modifies the system prompt. For prompt caching, which stores prefixes in the order `tools`, `system`, `messages`, this invalidates the system cache and the messages cache and leaves the tools cache valid. The speed setting has the same reach: moving between `speed: "fast"` and standard speed invalidates the system and message caches while the tools cache is kept.